**Quick one. I want to pull up my organization's record from Rust using the Anthropic SDK, but I don't see where an organization ID goes in the URL. What do I call?**

Call `retrieve` on the organization group in the beta namespace of the Anthropic Rust SDK (anthropic-sdk-rust):

```rust
// params is an OrganizationRetrieveParams
client.beta().organization().retrieve(params).await
```

This method takes `OrganizationRetrieveParams` and sends `GET /v1/organizations/me`. The path ends in the fixed word `me`, which is why you found no ID placeholder in it. Awaiting the call returns a `BetaOrganization`.

`retrieve` is the only method directly on `client.beta().organization()`. Other organization resources, such as API keys and external keys, sit in nested groups like `client.beta().organization().api_keys()` and `client.beta().organization().external_keys()`.